What an attacker gets decides priority, so the Claude Security plugin's report spec puts Impact first in each finding. Next come Where (file:line, function, CWE id), Link to the change (changes or commit scans only), and What (untrusted source, dangerous operation, why nothing in between stops it). The Exploit scenario must be concrete, Preconditions list what must be true, and the Fix addresses the root cause at the sink, not a patch at one caller. Each entry ends with `**Verification.** <n>/3 lens verifiers confirmed.` and sits under a heading such as `F1 — <title> (HIGH, confidence medium)`.